**What do the `+2` and `~3` mean in Claude Code's git status line example, and what happens in a folder that isn't a repo?**

A green `+N` counts staged files, and a yellow `~N` counts modified files. The script first runs `git rev-parse --git-dir` to check whether the current directory is a git repository. If it is, `git branch --show-current` supplies the branch, and the two counts are the number of lines that two diff commands print:

```bash
BRANCH=$(git branch --show-current 2>/dev/null)
STAGED=$(git diff --cached --numstat 2>/dev/null | wc -l | tr -d ' ')
MODIFIED=$(git diff --numstat 2>/dev/null | wc -l | tr -d ' ')
```

An indicator appears only when its count is above zero. Outside a repository, the status line falls back to just the model name and directory.